Langfuse is an open-source platform for agent observability and evaluation, while Elastic offers observability built on open source. Anthropic counts both among its partners for OpenTelemetry tracing, so either one can be the destination for traces from the Claude API and the Anthropic SDK. Those traces, each a full record of one request, can go to any platform that accepts the OpenTelemetry Protocol (OTLP), these two included.